**Worked example: three surprises when moving to a fresh copy of the road trip planner**

Suppose a developer clones the road trip planner quickstart from anthropics/claude-quickstarts, a Claude Managed Agents chat app, and brings along a `.env` from an older copy.

*First surprise: setup refuses a key.* The developer's Windy key was pasted with a space in it, and `./agents/setup.sh` turns it down. The script inserts each vendor key into a YAML body, so it will not take one that has quotes or spaces. Cleaning up the value removes that objection.

*Second surprise: the old `CLAUDE_AGENT_ID` has no effect.* Setup ran `ant apply` from the project directory, which wrote `claude-lock.json` next to `package.json`. The code in `src/lib/resources.ts` reads the planner, environment and vault IDs from that lockfile. Variables such as `CLAUDE_AGENT_ID`, whether in `.env`, `.env.local` or the shell, are consulted only when the lockfile lacks an entry. This keeps leftover IDs from steering the app to archived resources. The developer deletes them anyway, as the walkthrough suggests, to avoid confusion.

*Third surprise: a pasted session ID returns 403.* The developer puts a session ID from another app into the session cookie. Every route validates that cookie, because the ID is used directly in an API path and the server's Anthropic credentials have read access to all sessions in the workspace. `ownedSession()` in `src/lib/client.ts` demands a session that resolves, is owned by the planner agent listed in `claude-lock.json`, and remains live. The pasted session does not belong to the planner, so it is refused.